**Google Play subscription and the Claude Team upgrade**

Bought Claude through Google Play. Same limitation as the Apple App Store when moving to Team?

No. Subscriptions purchased through the Google Play Store are eligible for an in-place upgrade to the Claude Team plan. In-place means your existing organization is upgraded, its organization ID doesn't change, and some of your content carries over. Apple App Store subscribers are the ones who get a new, separate Team organization by default, because Apple doesn't allow third-party cancellation. Before you proceed, note that content moved into an organization can't be returned to a personal account.